Marek maintains a logistics dashboard and has spent months letting Claude Code keep notes about his repository between sessions. Lately Claude seems to know the early notes well but never acts on the ones near the bottom of the notes file.

The file in question is `MEMORY.md`, the index of Claude Code's auto memory, and it has two read limits: 200 lines and 25KB. At the start of a session, Claude Code loads only the first 200 lines or the first 25KB, whichever comes first. Everything past that point is dropped each time the index is read.

Marek should check both measures, because a file of 120 very long lines can pass 25KB before it gets near 200 lines. Bringing `MEMORY.md` back under both limits makes the entries at the end load again.